A software architect has drafted a design for a new billing feature and wants it looked at from a security angle. He wonders whether anything he can connect to Claude deals with reviews of designs.

The Pi Security plugin, listed in the Claude marketplace as an agentic product security platform, includes four design review tools:

```
pi_design_review_get
pi_design_review_markdown_create
pi_design_review_url_create
pi_design_reviews_list
```

Two of the names end in `_create`, one mentioning markdown and the other a URL. The remaining two end in `_get` and `_list`. Spelling matters when he refers to them: the list tool uses the plural `reviews`, while the other three use the singular `review`. He can add the plugin from its marketplace page through the "Add to Claude" link.